**How soon does a running Claude Desktop pick up a new `sshTransport` value on Windows?**

That depends on where the value comes from. A change in the Windows registry is applied by an open app at its next configuration check. A value from a bootstrap server or the Enterprise Admin Console is handled more cautiously: an open app adopts it only when the new value is `builtin`, and only after two consecutive configuration checks have returned it. Other values, such as `system-openssh`, take effect at the latest once the user has reopened the app and it has downloaded the configuration. A host that is already connected keeps its current SSH client until that connection drops.